**We're upgrading from Claude Sonnet 5 to Claude Opus 5.6. How do we find out when a response misses our schema, and is it the same on Amazon Bedrock?**

Mismatches are rare, but Claude Opus 5.6 can flag one with a new stop reason, `schema_enforcement_failed`. It applies to both structured outputs and strict tool use. Your current model never returns it, and neither do Claude Sonnet 5.5 or the Opus models from Claude Opus 4.1 through Claude Opus 5.5. Amazon Bedrock behaves differently: it returns an error in place of the stop reason.

Upgrade to the latest version of your SDK first. Then, when you see `schema_enforcement_failed`, throw the response away and send the request again, with a cap on the number of retries.